**Q: Seat tier events with null fields. Bad data?**

No, the nulls carry meaning. `claude_user_seat_tier_updated`, an activity type in the Compliance API feed (`GET /v1/compliance/activities`), records a change to an organization member's seat tier, with `previous_seat_tier` for the tier before and `current_seat_tier` for the tier after.

A null `previous_seat_tier` means the member previously had no seat assigned. A null `current_seat_tier` means the seat was removed. If your parser rejects records with a null in either field, it will discard the cases where a member without a seat received one and the cases where a seat was taken away.